For a choir's rehearsal planner, every change to a program file should record which section leader asked for it. The developer thinks of adding a `requested_by` field to the inputs Claude fills in when it edits files.

That field can't be added to the text editor tool on the Claude API. The tool is schema-less: where other tools need the developer to supply an input schema (the description of a tool's inputs), this one has its schema built into Claude's model, and the schema can't be modified. For Claude 4 and later models, a type and a name are all that the definition needs:

```python
tools=[{"type": "text_editor_20250728", "name": "str_replace_based_edit_tool"}]
```

The inputs are the built-in ones, such as `command`, `path`, `old_str` and `new_str`. The planner can note the requester in its own code at the moment it carries out the edit.